# Code review: parsing user activity and connector records from the Claude Enterprise Analytics API

The change under review is plain Python that processes JSON already fetched from the Claude Enterprise Analytics API. `record` is a parsed user-activity record, and `connector_name` is a name from the connector usage endpoint.

```python
unified = record["chat_cowork_unified_metrics"]
skills = record["chat_metrics"]["distinct_skills_used_count"] + 0
is_atlassian = connector_name == "Atlassian MCP server"
```

**Line 1 can raise a `KeyError`.** Per-product metric objects, such as the Office Agent or Cowork metrics, are on every record and hold zero counts when the organization does not use the product. Chat and Cowork unified, which brings Cowork's features into claude.ai chat, is the one exception. Deployments that do not offer it leave its fields out of the response altogether.

**Line 2 fails on `null`.** A guaranteed object does not guarantee each value inside it. Individual fields can be `null`, which signals that the value is not available. `distinct_skills_used_count` in `chat_metrics` is `null` whenever user activity is filtered by project. Replacing it with 0 would report that no skills were used, which the API did not say, so keep it as `None`.

**Line 3 never matches.** The connector usage endpoint normalizes names across sources. `Atlassian MCP server`, `mcp-atlassian`, and `atlassian_MCP` are all returned as `atlassian`.

Suggested revision:

```python
unified = record.get("chat_cowork_unified_metrics")  # absent if not offered
skills = record["chat_metrics"]["distinct_skills_used_count"]  # may be None
is_atlassian = connector_name == "atlassian"
```

The same `.get` treatment belongs in the parsers for skill, connector, and plugin usage, because unified usage is reported in the `chat_cowork_unified_metrics` object there too.